Sealed Safety Data is what shows up in your Google Cloud Storage bucket after you send test requests to an Enterprise Frontier Safeguards (EFS) workspace on Claude Models on Google Cloud (Anthropic managed). These objects don't demonstrate that Transcripts or Safety Cases arrive. EFS, a beta feature, has two storage settings in the Claude Console: **Sealed Safety Data storage** and **Safety Case and Transcript storage**. You select the same bucket under both during setup.